A staff engineer at a logistics company notices that six developers on one service get different results from Claude Code, Anthropic's agentic coding tool. Each of them has explained the project's conventions separately, and no two explanations match. She wants one shared starting point.

Anthropic's article "How to scale agentic coding across your engineering organization" recommends a project-level CLAUDE.md file for this. A CLAUDE.md file documents repository conventions, environment setup and project-specific behaviors. The step itself is small: create the file and check it into the repository root.

The location is what matters. Once the file is committed at the root, everyone working on the project inherits the same configuration and context automatically. Her six developers no longer have to supply that background one by one, and the article notes that such files grow in value when they are shared systematically across teams.